**Which client method does server-side refusal fallback go through?**

*I thought this was a regular feature and went looking for it under `client.Messages.New` in Go.*

It is a beta feature, so look under `client.Beta.Messages.New`. The request carries the `anthropic.AnthropicBetaServerSideFallback2026_07_01` beta along with a `Fallbacks` value that names the backup model:

```go
Betas: []anthropic.AnthropicBeta{anthropic.AnthropicBetaServerSideFallback2026_07_01},
```

When the primary model, such as Claude Fable 5.2, declines on policy grounds, the fallback model re-serves the request inside that same call. Check your platform before relying on it in the Claude Go SDK: server-side fallback is documented only for the Claude API and Claude Models on Google Cloud (Anthropic managed). Other platforms use the client-side middleware from `lib/betafallback`.